At a furniture retailer, customers send photos of damaged items during support conversations. The returns analyst wants those files pulled automatically from Zoom Contact Center into her claims queue, and her developer asks what access the integration needs.

The files are an engagement's attachments, and the matching permission is the classic OAuth scope `contact_center_attachment:read:admin`. A scope is a named permission that an app requests. The classic scopes reference in the Zoom plugin for Claude (`partner-built/zoom-plugin` in `anthropics/knowledge-work-plugins`) describes it as "View your contact center attachment information".

Only one API is associated with the scope: Get an engagement's attachments. The developer adds `contact_center_attachment:read:admin` to the app so that it can make this call for each engagement the analyst needs.